**Q: I've never touched Webflow. I assume I'd need to learn it first, and that Claude would hand me a pile of code to host and maintain. Is that about right?**

The Webflow listing on the Claude marketplace says otherwise on both counts. To newcomers it says, "You do not need to learn the product first." On the output, it says that what an agent builds is a real website with production hosting and a content management system behind it, "not a code export you are then responsible for maintaining." You describe what you want in plain language, and the agent builds it in Webflow. The listing adds that you can open the visual editor whenever you want to take over by hand.